On a third-party deployment, changing the organization's **Content capture** checkboxes doesn't determine what a Cowork session's OpenTelemetry events carry; the setting such a session follows is the managed configuration key `otlpContentCapture`. Otherwise, a Cowork session running on a user's own computer answers to two settings at once, the organization's checkboxes and that same device key. Cowork monitoring is offered on Team and Enterprise plans.